**Hosting a Claude Agent SDK agent for development, internal tools or batch jobs**

An agent with no callers outside your network, which you are willing to restart manually, needs only one host. This describes local development, cron and batch work, internal tools and single-tenant apps. Run the Claude Agent SDK container on a machine you operate, let Compose handle restarts, and bind-mount `/data` so saved conversations survive. Two signals show you have outgrown the setup: a caller beyond that machine needs a URL, or restarting by hand is no longer tolerable. The Claude Cookbook's Python hosting notebook calls this arrangement tier 1, Docker, below Modal and Kubernetes.